Redact a Memory Version is an operation in the beta Memory Stores API of Claude Managed Agents for Amazon Bedrock. It is sent as a POST request to the path of a memory version with `/redact` appended. The path names both the memory store, through `{memory_store_id}`, and the version, through `{memory_version_id}`.

```
POST /anthropic/v1/memory_stores/{memory_store_id}/memory_versions/{memory_version_id}/redact
```